**Second turn of a Claude message thread: what goes in the body, and do I repeat the system prompt?**

Send only the messages added since the previous response, plus a `thread` object that points at that response's `id`. Do not repeat the system prompt or the tool definitions. On a continue request, including `system` or `tools` at all, even as `null`, returns a 400, so remove the keys entirely.

```json
{
  "model": "<model id>",
  "max_tokens": 1024,
  "messages": [{"role": "user", "content": "Make day two shorter."}],
  "thread": {"type": "continue", "previous_message_id": "<previous response id>"}
}
```

If your serializer writes unset fields as `null`, configure it to omit them. Message threads are a Messages API beta, and this request needs the header `message-threads-2026-08-12` just as the create request did.